"Serve residents faster" is a use case on Anthropic's Claude for government page. It describes a plain-language assistant that answers residents' questions around the clock on three subjects: food assistance, health coverage, and housing support. The assistant does not settle everything itself. Eligibility decisions and incomplete cases are handed to a caseworker.